A banner reading "Your request was declined" has upset several customers of a DevOps chat assistant. The developer wired it to appear whenever a customer's Anthropic access entry came back empty, and it now appears for the whole customer list.

An empty entry is not a refusal. Each Claude Platform user profile, the per-customer record whose ID goes on requests, has a `programs` field with a key for each Anthropic program. A `null` value says only that Anthropic has no status to report for that program. A rejection looks different: an object whose `status` is `rejected`.

There is also an organization-wide cause to consider. When Anthropic hasn't enabled programs for the platform's own organization, all keys in `programs` are `null` on its user profiles. The banner belongs on `rejected` alone, with neutral wording for `null`.